For an evening coding class, an instructor builds a toy record-store agent and wants the projector to show what Claude is weighing before each lookup. She needs readable reasoning in the API response, with no extra prompt asking Claude to explain itself afterward.

Adaptive thinking with summarized display on the Claude API provides that. The `thinking` parameter turns reasoning on, and `display` set to `"summarized"` gives the thinking blocks text to print. Anthropic's Python inventory agent tutorial sends this request, where `SYSTEM` is the system prompt, `get_record` the tool definition and `messages` the history:

```python
response = client.messages.create(
    model="claude-opus-5-6",
    max_tokens=16000,
    thinking={"type": "adaptive", "display": "summarized"},
    system=SYSTEM,
    tools=[get_record],
    messages=messages,
)
```

The class reads the text from `block.thinking` on blocks of type `thinking`. Some steps may show none, since `claude-opus-5-6` can skip thinking when the next step is obvious.